A reviewer at a construction-scheduling startup reads a teammate's compose file, sees `http://localhost:8080` as the forwarding target, and asks why certificates were generated if that hop has no `https`.

The certificates are used one layer further in. With MCP tunnels on Claude Platform (research preview), the proxy container listens on `:8080` over plain WebSocket. A TLS handshake called inner TLS then takes place inside that WebSocket stream, using the certificate and key named in the proxy config:

```yaml
listen_addr: ":8080"
tls:
  cert_file: /data/tls.crt
  key_file: /data/tls.key
```

Anthropic verifies this inner handshake against the registered CA. In the manual Docker Compose install, the developer signs `data/tls.crt` with a self-generated CA and registers `data/ca.crt` in the Claude Console, on the tunnel detail page under **Certificates**. The `http://` target in the compose file is therefore correct as written.